An answer from the Claude Messages API can be cut off because it used up the token allowance given in the request. The response is still a successful one, so the sign of truncation is its `stop_reason` field, which holds `"max_tokens"`, the same name as the request parameter that set the limit. In the Python SDK the test looks like this:

```python
if response.stop_reason == "max_tokens":
    print("Truncated at the requested limit")
```

From there, raise `max_tokens` or make a further request that continues the response. Different steps apply when the beta Resumable Messages feature is enabled.